Enterprise Frontier Safeguards (EFS) onboarding calls are the user profile calls and eligibility list calls that a company makes to onboard a customer on Claude Platform. Their credential requirement is set at the organization level. A credential for any workspace works, provided the workspace belongs to the organization that carries the customers' traffic. Messages API requests behave differently: each goes through the workspace its credential acts on, and the wrong one can serve it without EFS.